When a team's actual practice drifts from its stated position, the playbook-monitor surfaces proposals, and when a contract is reviewed, the review skills diff it against the team's positions. These two jobs, tied to `/review-proposals` and `/review`, both draw on the same playbook positions. Those positions are gathered during the cold-start interview, the onboarding step of the commercial-legal plugin in Anthropic's claude-for-legal GitHub repository.